The AI Contribution Policy of the Model Context Protocol (MCP) project sets out the rules for using AI when contributing to the project. It is one of the standing MCP project policies, which apply to everyone who takes part in meetings, on Discord, or in a repository under the `modelcontextprotocol` GitHub organization.